**Finding the leave entitlement in the employment-legal plugin**

How many hours or weeks of leave apply depends on both the type of leave and the jurisdiction where the employee works. In the employment-legal plugin from Anthropic's claude-for-legal repository, Claude finds that entitlement in the jurisdiction table stored in `~/.claude/plugins/config/claude-for-legal/employment-legal/CLAUDE.md`, the plugin's configuration file. Reading that table, together with the same file's Systems section, is step one of the instructions in the log-leave skill, which adds new leaves to the leave register.